# Design note: what the TypeScript MCP weather server depends on

The weather server from the Model Context Protocol (MCP) TypeScript quickstart relies on four npm packages and one external service. This note records where each one appears.

**Packages.** After the `weather` directory is created and entered, `npm init -y` initializes the project and two commands install everything:

```bash
npm install @modelcontextprotocol/server zod
npm install -D @types/node typescript
```

The first line adds the regular dependencies, which the entry file `src/index.ts` imports. Under TypeScript MCP SDK 2.0.0 or higher, `McpServer` comes from `"@modelcontextprotocol/server"` and `serveStdio` from `"@modelcontextprotocol/server/stdio"`. The schema library is installed as `zod`, yet its import path is longer: `import * as z from "zod/v4";`.

**Compiler settings.** The second line adds the dev dependencies, and `tsconfig.json` in the project root configures compilation. It lists `"types": ["node"]`, sets `"target": "ES2022"`, and gives both `"module"` and `"moduleResolution"` the value `"Node16"`. Source is read from `"rootDir": "./src"` and written to `"outDir": "./build"`, with `src/**/*` included and `node_modules` excluded. The options `strict`, `esModuleInterop`, `skipLibCheck` and `forceConsistentCasingInFileNames` are all `true`.

**External service.** Weather data comes from the National Weather Service API. Two constants describe the connection, and the request helper builds two headers:

```typescript
const NWS_API_BASE = "https://api.weather.gov";
const USER_AGENT = "weather-app/1.0";

const headers = {
  "User-Agent": USER_AGENT,
  Accept: "application/geo+json",
};
```

Requests thus identify the server as `weather-app/1.0` and ask for responses of type `application/geo+json`.